A refused turn in Claude Managed Agents is identified from the idle event. The refusal, a decline by a safety classifier, finishes the agent's turn and sends the session to idle. Two fields on that event matter, `stop_reason` and `stop_details`, and the turn counts as refused when either one has the type `refusal`.